**Q: Am I right that every time the bundled CLI is updated, a new patch version of the Claude Agent SDK for Python follows without anyone starting a release by hand?**

That's right. Each bump of the bundled Claude Code CLI version automatically produces a new SDK patch release, and this automatic flow is the most common release path for `claude-agent-sdk`. It begins when a commit that updates `_cli_version.py`, the file holding the bundled CLI version, is pushed to `main` with a message in this form:

```
chore: bump bundled CLI version to X.Y.Z
```

Here `X.Y.Z` stands for the new CLI version, as in `chore: bump bundled CLI version to 2.1.25`.